**Q: I've negotiated vendor deals for years, and I'd expect a tool like `/review-contract` to open with the most aggressive redlines possible so there's room to give ground. Is that its approach?**

No. The redline best practices in the `/review-contract` skill, part of the Legal plugin in Anthropic's knowledge-work-plugins repository, ask for balance: proposed language should be firm on critical points but commercially reasonable. The skill gives its reason plainly: "Overly aggressive redlines slow negotiations." The same guidance asks Claude to be specific. A redline, meaning a proposed edit to the contract, should be exact language that is ready to insert into the document, and vague guidance about what ought to change does not meet that standard.